**Q: I removed `permission_policy` from my agent file to get the default back, but `ant apply` says no change. Shouldn't deleting a key reset it?**

Not reliably. To change or reset a key inside a field, such as a toolset's `default_config` or the `permission_policy` within it, write out the full value you want, even the default. Don't delete the key or write `{}`. This example sets the policy explicitly to `auto`:

```yaml
tools:
  - type: agent_toolset_20260401
    default_config: {permission_policy: {type: auto}}
```

After a deletion, the Anthropic CLI's `ant apply` can report no change and keep the old value on the Claude Managed Agents resource. Any other update to that resource can then reset the key to its default without showing it in the plan. `metadata` behaves differently: deleting a key there does remove it.